To see all the end customers that Anthropic is currently restricting or banning on Claude Platform, list your user profiles and pass both `enforcement_status[]=restricted` and `enforcement_status[]=banned`. Together the two filters cover every profile with an open enforcement action. If you care about just one end customer and have their `uprof_` ID, a list is unnecessary, because you can retrieve that profile directly:

```
GET /v1/user_profiles/{id}
```